**Q: I'm poking around the email-agent demo in anthropics/claude-agent-sdk-demos. Chat replies are fine, but can the agent show something like a live list or board that sticks around and that I can interact with?**

Yes. The email-agent demo includes a UI State and Components System for this purpose. With it, a developer builds UI components that are persistent and interactive, and that both display and manipulate structured data inside the email agent. The demo ships a Task Board as a complete example: tasks sit in Kanban columns named To Do, In Progress and Done. To get a widget of your own, you define the shape of the data, write a React component that shows it, register that component, and write an action that changes the data.